No clear model preference at the start of a project? For most workloads on Claude Platform, the advice is to begin with the model built for complex projects such as knowledge work and long-running agentic coding. That model is Claude Opus 5.6, and its ID is `claude-opus-5-6`. If the organization uses zero data retention, a look at the data retention requirements comes before the decision.